The value `"manual"` in `trigger_context.type` marks a Claude Managed Agents deployment run that was started on demand and not by the deployment's cron schedule. A developer can start such a run at once, for instance to try out a deployment, and a paused state does not block it. The request is `POST /v1/deployments/{deployment_id}/run` (RunDeployment), part of the beta API enabled by `anthropic-beta: managed-agents-2026-04-01`.